**`/etc/claude-runner-egress.nft`**

`/etc/claude-runner-egress.nft` is the file that holds the example runner egress rule for Claude Code's self-hosted Agent Proxy, which is in public beta. The runner egress rule is the outbound network rule applied to self-hosted runners. This version is an nftables ruleset that defines the table `inet claude_runner`, and you save it as root on the runner's Linux VM. It is written for a runner that runs directly on the VM as the user `claude`, and it requires the `nftables` package. Traffic from containers isn't matched by it.

```text
table inet claude_runner
delete table inet claude_runner
table inet claude_runner {
```

Those are the file's opening lines.